**Code review: a prompt cache breakpoint on a timestamped block**

The change under review sends requests to the Claude Messages API. Each prompt consists of a long, fixed style manual, followed by a block holding the current time and the incoming user message. The author attached this marker to the final block:

```json
"cache_control": {"type": "ephemeral"}
```

**Reviewer:** That marker is the cache breakpoint, the point at which the prompt prefix gets written to the cache. The block it sits on is different in every request. A hit demands that all text and images up to and including the marked block be 100 percent identical, so the timestamp alone rules out a match.

**Author:** The manual never changes, though. I expected the lookback, the search for a match at earlier positions in the prompt, to pick it up.

**Reviewer:** Lookback can only find entries that earlier requests wrote at their own breakpoints. Writes occur at the breakpoint and nowhere else. No request has ever placed a breakpoint at the end of the manual, so no entry exists there. Every entry we write includes the varying block, and its prefix hash never matches again.

**Author:** So the marker moves up one block?

**Reviewer:** Yes. It belongs on the last block that stays the same across requests, which here is the end of the manual. Timestamps, per-request context and the incoming message go after it. Keep the marker in that same location on every call.

**Author:** How do I confirm the fix?

**Reviewer:** Use cache diagnostics. The API compares consecutive requests and reports where the prompt prefix diverged, which saves checking much of this by hand.